**Code review: a prompt caching helper that trips over thinking blocks (Python, Claude API)**

Prompt caching reuses earlier prompt content up to a breakpoint, which is marked with `cache_control` on a block. The helper under review prepares a follow-up request after a response that contains `thinking` blocks, which hold Claude's reasoning.

```python
def prepare(messages, assistant_content, cache_setting):
    assistant_content[0]["cache_control"] = cache_setting
    messages.append({"role": "assistant", "content": assistant_content})
    return messages
```

**Comment 1, blocking.** A response that includes thinking starts with a `thinking` block, so index 0 puts the breakpoint on it. The API answers with the 400 error `messages.{i}.content.{j}.thinking.cache_control: Extra inputs are not permitted`. Mark a later block. Nothing is lost, because thinking that precedes the marked block is cached along with it.

**Comment 2, blocking.** The function returns with the assistant message last. If that response was cut off mid-reasoning, its final block is thinking, and the request fails with ``The final block in an assistant message cannot be `thinking`.`` Two remedies exist: append a `user` message after it, or drop the cut-off message and resend with a larger `max_tokens`.

**Comment 3, on the proposed workaround.** The author suggested moving a trailing thinking block into the next `user` message. That swaps one 400 for another: ``messages.{i}.content: thinking blocks may only be in `assistant` messages``. The block has to stay in, or return to, the assistant message that produced it.

Suggested version:

```python
def prepare(messages, assistant_content, user_text, cache_setting):
    messages.append({"role": "assistant", "content": assistant_content})
    messages.append({"role": "user", "content": [
        {"type": "text", "text": user_text, "cache_control": cache_setting}
    ]})
    return messages
```